# Pauses and completion in programmatic tool calling

In programmatic tool calling on the Claude API, Claude writes code that runs in a code execution container and calls the developer's tools from there. The feature needs code execution tool version `code_execution_20260120` or later. One such run can span several requests, because the code stops when it needs a result from the client.

Once the client supplies that result, execution continues from the point where it stopped and works on the returned data. The response to this continuation takes one of two paths: it pauses again with further programmatic `tool_use` blocks, or it finishes the code execution so that Claude can carry on with the turn.

Two fields identify a pause. The response has `stop_reason: "tool_use"`, and it contains a `tool_use` block whose `caller`, the field recording how a tool was invoked, names a code execution version. The client then sends one user message with a `tool_result` for each pending programmatic call. This exchange repeats as often as the code pauses.

Completion looks different. The final response opens with a `code_execution_tool_result` block, tied by `tool_use_id` to the `server_tool_use` block that started the code. Claude's `text` answer follows, and the stop reason is `end_turn`:

```json
{
  "content": [
    {
      "type": "code_execution_tool_result",
      "tool_use_id": "srvtoolu_abc123",
      "content": {
        "type": "code_execution_result",
        "stdout": "Analysis complete. Top 5 customers identified from 847 total records.",
        "stderr": "",
        "return_code": 0,
        "content": []
      }
    },
    { "type": "text", "text": "I've analyzed the purchase history from last quarter." }
  ],
  "stop_reason": "end_turn"
}
```

The inner `code_execution_result` object holds what the code printed in `stdout`, along with `stderr`, a `return_code` (0 in this successful run) and a `content` array.